**Callback threads in the Zoom Video SDK for Windows**

Callbacks from the Zoom Video SDK for Windows execute on SDK threads rather than on the application's main thread. Four rules follow. Heavy operations stay out of callbacks. `cleanup()` is not called from within a callback. Data bound for the UI thread travels through thread-safe queues. Shared state is accessed under a mutex. The video-sdk/windows skill in the partner-built Zoom plugin for Claude gives these as its thread safety guidance.